**A firewall will not stop the web tools**

Even with a self-hosted sandbox, the web tools in Claude Managed Agents (beta) run on Anthropic's servers, beyond the reach of your firewall rules. Domain lists are what restrict them. A support agent that reads your help center needs that site on its `web_fetch` list and nothing more, while its `web_search` list names the sites you want search results from. Both lists go in `allowed_domains`, set separately on each tool.